**Q: After Claude Code compacts a long conversation, I want to feed some information back in. I figured PostCompact is the event for that. Correct?**

That's a common mix-up. PostCompact does fire after compaction, but it isn't the event for re-injecting context. Use a SessionStart hook with the `compact` matcher instead.

Compaction drops a lot of detail from a long conversation. A SessionStart hook whose matcher is `"compact"` runs right after that happens, and whatever it prints goes back into Claude's context. Plain text is enough: when a hook exits with code 0, Claude Code ignores plain standard output on most events, but SessionStart is one of the events where that text gets added to context. So have the hook's command print what you want restored and exit 0.